**The application-data directory on the new device before a copy**

An application-data directory that already exists on the new device should be deleted before an administrator copies Claude Desktop on third-party (3P) data there. Deleting it removes anything the user created in it. Copying on top of it and replacing files of the same name has its own cost: chats that the user made on the new device no longer appear in the app. Before any of this, quit Claude Desktop on both devices without signing out. Closing the window isn't enough.